**Our brand stuff is in a wiki and a shared drive. Can Claude build a design system from those? And what if I haven't hooked anything up?**

Use the Build from connectors card on a new design system's page. It's meant for a brand kept in a design tool, shared drive or wiki that you've connected to Claude. Claude looks for which of your connectors holds brand or design work, reports what it found, and offers to build from it. With nothing connected, the card still works: Claude asks a few short questions about your brand and writes a draft from your answers. Design systems are in beta on Pro, Max, Ultra, Team and Enterprise plans. The Free plan doesn't include them.